**How do I authenticate a call to the Access Transparency transparency log? A curl example would help.**

Authenticate as you would for any other Claude Compliance API request: put your Compliance Access Key in `x-api-key` and include the `anthropic-version` header. Your organization must also have the Compliance API enabled. The transparency log itself is in beta.

This curl command uses an organization-level key to fetch the latest checkpoint, the signed statement of the log's current state:

```bash
curl --fail-with-body -sS \
  "https://api.anthropic.com/v1/compliance/transparency_log/checkpoint" \
  -H "x-api-key: $ANTHROPIC_COMPLIANCE_ACCESS_KEY" \
  -H "anthropic-version: 2026-10-21"
```

All six transparency log endpoints take these two headers.